How much context can a request use, and how long can the reply run? For one pair of Claude API models, the answers are 1M tokens of context window and 128k max output tokens. No larger window sits above the default, because 1M is the default and the maximum at once. The pair with these limits is Claude Fable 5.2 and Claude Mythos 5.2.